**Q: After moving to `claude-fable-5-2`, my chat app gets a 400 saying `The block is bound to a different conversation`. It's the same conversation! We only let users edit an earlier message.**

The edit is the cause. On Claude Fable 5.2 and Claude Mythos 5.2, changing earlier turns invalidates the thinking blocks that the model produced after them.

The Claude API runs a prefix check, which tests whether anything ahead of a thinking block (the `system` prompt, the `tools`, or any earlier message) differs from when the block was generated. Your request sends those blocks back after a modified message, so it fails the check, and these two models answer a failed check with a 400 error carrying exactly that text.